Being an Admin in the Claude Console covers only part of what a customer-managed encryption key (CMEK) setup on Claude Platform on AWS asks of you. The organization must already have CMEK turned on. You also need the ability to make a KMS key and give it a policy in the AWS account where the organization is hosted. In AWS terms, those two abilities are `kms:CreateKey` and `kms:PutKeyPolicy`.